"When brute-force reveals √n" is a pattern in the math-olympiad skill's `known_constructions.md` (anthropics/claude-plugins-official). It says that if brute-forcing n=2..8 produces a sequence that fits `an + b√n + c` better than `an + b`, the optimal structure has √n-sized blocks. The next step it recommends is to look for a construction parameterized by k in which k=√n balances two competing costs, for example k things each of size n/k.